If you're signed in to claude.ai and want Claude Code to authenticate to your organization's LLM gateway instead, the amount of work depends on the credential variable. One variable replaces the claude.ai login immediately, in both the CLI and the VS Code extension, with nothing left to do once the gateway variables are in place. That variable is `ANTHROPIC_AUTH_TOKEN`, the one used for bearer-token gateways.